Other eligible organizations that share your Verification Portal profile are affected by a decision you make for just one of them. They get the Compliance API, and activity recording begins there as it does in your own organization. An Organization Admin also becomes able to switch off Anthropic Human Review. Both effects come from a single step on Claude Platform on AWS: accepting the terms for Enterprise Frontier Safeguards (EFS), which is in beta.